**My brand-new plugin already shows usage numbers. Are they real and live?**

*Published an hour ago and the Usage tab has figures in it. I also want a year of history in a spreadsheet eventually.*

Check whether the tab is marked **Preview**. Until usage is recorded for your plugin, the **Usage** tab in the Claude directory developer portal carries that label and displays sample numbers rather than yours. Real figures aren't live either: they are computed once a day in UTC, and the tab shows the date that the data runs through. For the spreadsheet, you can export the figures as CSV, but the period you choose can be at most 90 days, so a single view won't span a year.